**Cheat sheet, please: which Ruby SDK methods cover an agent's whole life in Claude Managed Agents, from making it to retiring it?**

Four calls do it, all under `client.beta.agents`. `create` makes the agent, `update` changes it, `versions.list` enumerates its versions, and `archive` archives it. The last three take the agent ID as their first positional argument.

```ruby
agent = client.beta.agents.create(
  name: "Coding Assistant",
  model: :"claude-opus-5-6",
  system_: "You are a helpful coding assistant.",
  tools: [{
    type: "agent_toolset_20260401",
    configs: [
      {name: "web_fetch", enabled: false},
      {name: "web_search", enabled: false}
    ]
  }]
)

client.beta.agents.update(agent.id, version: agent.version, system_: "Always write tests.")
client.beta.agents.versions.list(agent.id)
client.beta.agents.archive(agent.id)
```

Agents are persistent, so run `create` during setup, store the ID it returns, and keep it out of the request path.